A board-game publisher is building an agent that reads playtest reports, and the team plans to use Managed Agents. One developer goes hunting for the setting that lets Claude open several reports in the same step.

Nothing needs enabling. Parallel tool use, in which Claude calls multiple tools in a single response, is always on in Managed Agents. That differs from the Messages API, where it is on by default and can be turned off with `disable_parallel_tool_use: true` inside `tool_choice`.

For Managed Agents the status is beta, and it covers all models on three platforms: the Claude API, Claude Platform on AWS, and Claude Models on Google Cloud (Anthropic managed). The publisher should check that it is deploying on one of those three and that beta status suits its plans.